A product lead for a ticket triage tool on the Claude API wants one comparison to decide from. The engineer's draft lists only a speedup figure for the winner.

The hand-over of a measured latency search is fuller. It sets side by side the two results (fastest eligible at no more than today's cost, and fastest eligible within the cost limit), their ties and the baseline. Each shows seconds at the chosen percentile, the second wait if a second latency measure is limited, quality, cost per task and the number of full passes over the eval.

Under each result goes every kept change's share: how seconds, quality and cost move when it alone is removed. Where the search ended before a change was removed, its own measured ratio appears instead, labeled so. Nothing more is billed just to fill in the report.